**Four mistaken beliefs about starting a Managed Agents session**

Each belief below concerns CreateSession in Claude Managed Agents (beta, `anthropic-beta: managed-agents-2026-04-01`), the request that starts one run of an agent.

**"The system prompt goes in the session body."** It does not. `system`, along with `model`, `tools`, `mcp_servers` and `skills`, lives on the agent. One session can still use different values by setting its `agent` field to the overrides form, `{type: "agent_with_overrides", id, version?, ...}`.

**"Overriding the model leaves the agent's other model settings alone."** A `model` override does not carry over the agent's `effort`. When the override has no `effort`, the session uses the default effort level of the overriding model. Leaving out `inference_geo` has a similar effect: the agent's pin is cleared for that session. Both values are applied when the override includes them.

**"A `system.message` can be slipped into `initial_events` instead."** The `initial_events` field, which sends events at creation, takes only `user.message` and `user.define_outcome`. It accepts no `system.message` and none of the tool-result kinds.

**"An `amount` of `"500"` allows five hundred dollars."** In a `budget`, the hard cap on a session's list-priced spend, `amount` is an integer string in cents. The value `"500"` is $5, and `"2500"` is $25.00:

```json
"budget": {
  "type": "limit",
  "max_list_cost": { "amount": "500", "currency": "USD" }
}
```